An internal error, status `500`, from the Claude Tag API is handled the same way as a `503`, which is usually temporary. Resend the unchanged request with exponential backoff, and limit the number of retries. Two kinds of request are excluded from this plain resend: one that creates a Bundle, and one for a Bundle's repositories or plugins. The Claude Tag API is a beta for Claude Enterprise organizations only.